Rehost and Replace are two options that the README of Anthropic's code-modernization plugin for Claude Code treats separately from its build commands. Rehost means moving a system as it is, and Replace means buying a product. Neither changes any code, so none of the plugin's build commands (`modernize-uplift`, `modernize-transform`, `modernize-reimagine`) applies to them. The README adds that the plugin's analysis is still useful in both cases.